**Which message content placements does Claude API version `2026-10-21` refuse? I'm auditing our message builder before upgrading.**

Two placements of content blocks return a 400 `invalid_request_error` on that version. The first is a `document` block placed directly in a message whose role is `assistant`. The second is a `text` block carrying non-empty `citations` in a message whose role is `user`. In your audit, check each block together with the role of the message that contains it, since both rules depend on that pairing. Look in particular at code that copies blocks from one role to the other, such as quoting cited text inside a user turn. A 400 isn't retryable, so the message structure has to change.